A backend engineer wants to pass details that change with every request to a shopping assistant. His first idea is to rewrite the top of the prompt each time.

The design rules in the `CLAUDE.md` of anthropics/commerce-agents exclude that approach. The static prompt and `tools[]`, the list of tool definitions, are the same bytes on every turn. Per-request data goes somewhere else: in a fenced system message placed after the user's message. History is append-only, so new messages are added at the end and earlier ones are left as they are.

The engineer should therefore leave the prompt and tool list untouched and put his changing details in that later system message. One condition applies: a model before 5.5 gets a different loop, which `docs/deployment.md` describes under "Earlier models".